Over lunch, Priya's former classmate said he was curious about Claude Code but did not want to commit to anything before trying it on his own side project. Priya uses Claude Code daily and wondered whether she could give him a trial run herself.

The Claude Code command `/passes` is made for this: it shares a free week of Claude Code with friends. Priya runs it from inside a session by typing it at the start of a message:

```
/passes
```

The command is visible only if the account is eligible. To find out, Priya can type `/` followed by a few letters to filter the command menu. If `/passes` appears there, she can use it to share the free week; an account that isn't eligible won't see the command.